**I assume that updating our jurisdictions through `/commercial-legal:customize` reaches the other claude-for-legal plugins too. True?**

True. Company name, industry, jurisdictions, practice setting and stage are shared-profile fields, and the skill in Anthropic's commercial-legal plugin directs Claude to write changes to them in the shared company file:

```
~/.claude/plugins/config/claude-for-legal/company-profile.md
```

Claude is also told to point out the reach of the edit with this note: "This change affects all 12 plugins — any plugin that reads your jurisdiction footprint now sees [new value]." A jurisdiction update made from the commercial contracts plugin is therefore not confined to that plugin.